A marketer who wants several headline or subject line options, or who has to rework a message for a particular platform, audience and brand voice, is the intended user of one skill in Anthropic's marketing plugin. The same skill handles writing marketing content in general, from case studies and press releases to landing pages, email newsletters, social media posts and blog posts, and it adds channel-specific formatting and SEO recommendations. It is called draft-content, and its file is marketing/skills/draft-content/SKILL.md in the GitHub repository anthropics/knowledge-work-plugins.